# Adaptive thinking is already the default on preserved-thinking models

Claude models with preserved thinking, including `claude-haiku-5-5` and `claude-fable-5-2`, think adaptively even when a Claude API request never mentions thinking. That default matters when such a request hits the error about a thinking block "bound to a different conversation" and you want the API to drop the invalid blocks. The fix requires introducing a parameter you weren't sending, but it has no other effect: `type` set to `"adaptive"` matches what the model was doing. Add `thinking` with that type and `block_binding.prefix_mismatch_behavior` set to `"drop_block"`, plus the header `anthropic-beta: thinking-binding-controls-2026-08-01`.